**`[-]`, Ctrl+X then Ctrl+A, and `abovePrompt:toggle` in Claude Code**

`[-]` is the mark Claude Code draws at the right end of the expanded band's first row in the terminal. The band is the area above the prompt where mods can draw. While a mod draws there, clicking the mark in fullscreen rendering collapses the band to one row. Ctrl+X then Ctrl+A collapses it too, whether the prompt, the band, or a pane has keyboard focus. Users can bind other keys to this through the `abovePrompt:toggle` action.